An engineer on a garden-design app inspects the server where the agent's tools run and finds the remembered client preferences there as downloaded files. In the earlier prototype, run in Anthropic's containers, she never saw any copying. She asks whether something is misconfigured.

Nothing is. Claude Managed Agents materializes memory stores, the files an agent keeps between sessions, differently by environment type. In a cloud environment, Anthropic mounts a live FUSE filesystem. In a self-hosted environment, the SDK worker downloads a working copy and syncs it. That worker is `EnvironmentWorker`, or its `handle_item()` in Python, `handleItem()` in TypeScript or `HandleItem()` in Go. It reconciles after tool calls, at most once per sync interval (15 seconds by default), and the store on Anthropic's side remains the source of truth. Self-hosted memory stores aren't available on Claude Platform on AWS or Claude Models on Google Cloud (Anthropic managed).